**Change service account: replacing an archived operator**

**Change service account** is the Claude Console button that assigns a new operator service account to a Linked billing app (Claude Platform OAuth, beta). After unlinking customers in the Console:

1. Create another service account and its federation rule. It must be a member of the app's default workspace.
2. On the **Client authentication** tab, click **Change** under **Operator service account**, select it, and click **Change service account**.
3. Make the back end authenticate as it, and wait a few minutes.
4. Have each customer link again with their existing user profile, then store the new connection ID and OAuth tokens in place of the earlier ones.